**Are `system.message` events being off for a newer model a Microsoft Foundry limitation? We're wondering whether moving our self-hosted Claude Managed Agents server to the Claude API would change the default.**

Switching wouldn't change it. For a model that is newer than your server's release, `system.message` events are off by default under every `inference.provider` value: `anthropic`, `bedrock`, `vertex`, `foundry`, and `gateway`.

The setting to look at is `system_message_supported`, which belongs to model entries, the per-model entries in the server's settings. Read what the Configuration reference says about `system_message_supported` before you turn the events on. If you do add a model entry, set its `effort_default` as well, and restart your servers after the change.